Priya manages software purchasing at a materials research institute on a Claude Enterprise plan. A visiting student with a Pro account keeps showing off research tools inside Claude, yet nobody at the institute can get them. Priya wants to know whether they bought the wrong plan.

The tools are Claude Science, which adds scientific research capabilities to Claude. It requires a Pro, Max, Ultra, Team or Enterprise plan, so the institute's plan type qualifies. Claude Science is in beta, however, and it isn't available to some Enterprise organizations yet. It also isn't available to organizations whose data and compliance configuration isn't supported yet.

On Team and Enterprise plans there is a further condition: an Owner has to turn Claude Science on once it's available for the organization. That happens in **Organization settings > Claude Science**, where the Owner selects **Set up**.